Five minutes after IT set her personal gateway token, a financial controller opens the Claude Office add-in and it behaves as if it were never configured. She messages the administrator, convinced the change failed.

What she sees is a cache. As the `update-user-attrs` command of the `claude-for-msft-365-install` plugin explains, Microsoft Graph writes of extension attributes succeed immediately, but the add-in doesn't read them from Graph. It gets them from the user's ID token at NAA sign-in, and Azure's STS caches token claims. A new value can therefore take up to an hour to appear for a given user.

The administrator can tell her to wait and retry. Fully quitting the Office app forces a fresh NAA token on the next launch. Closing only the taskpane, the add-in's panel inside the app, doesn't count as quitting.